Every time Amara, a research software engineer, opened a new terminal, she had to retype an export command before her video program would start. She wanted the library location recorded in the build configuration.

RPATH, a library path set on the build target, covers this. For a Zoom Video SDK project on Linux, the Zoom plugin's Qt5 dependencies guide, in Anthropic's knowledge-work-plugins repository, sets it in CMakeLists.txt:

```cmake
# Set RPATH
set_target_properties(${PROJECT_NAME} PROPERTIES
    BUILD_RPATH "${CMAKE_SOURCE_DIR}/lib/zoom_video_sdk"
    INSTALL_RPATH "${CMAKE_SOURCE_DIR}/lib/zoom_video_sdk"
)
```

Both `BUILD_RPATH` and `INSTALL_RPATH` receive the same value, the directory that holds the SDK's bundled Qt5 libraries. The guide marks the CMake RPATH as the recommended alternative to exporting `LD_LIBRARY_PATH` when libQt5Core.so.5 cannot be opened, and it lists a correct RPATH among the fixes for a conflict with system Qt5.